**The recap Cowork drafted is accurate, but it doesn't sound like us and I'm not sold on the angle. Any quick fixes?**

Claude Cowork gives you one fix for each complaint. For structure and voice, drop an example you like into the working folder, the folder Cowork reads from, and Cowork matches it. A past recap deck you were happy with would serve. For the angle, ask for options by adding this to the prompt:

```
draft three versions with different angles
```

Then read the three versions and pick the one that works best. The first technique changes what's in the folder, and the second changes what you ask for.